A regional account executive has to present last quarter's results to her leadership, and her pipeline, wins and churn figures all live in Salesforce. She would rather not rebuild the readout by hand.

Anthropic's Artifacts page shows this case made with Claude Slides. The user connects Salesforce and asks for a QBR (quarterly business review) deck with this prompt:

```
Pull Q3 pipeline, closed-won, and churn for my accounts from Salesforce and make a 10-slide QBR deck for my regional leadership. Lead with the number against the target, then top wins, top risks, and next quarter's plan. Keep it to one chart per slide.
```

The result Anthropic describes is a deck that opens with the number against target, followed by top wins, top risks and next quarter's plan, ready to edit.